# Why won't Claude Desktop download this file from my SSH host?

Downloads from a remote session's folders depend on the `remoteFileDownloads` key (`limited`, `all`, or `none`) and on the file's extension. Work through these checks in order.

**1. Is the type always refused?** Under `limited` and `all` alike, Claude Desktop rejects a fixed set of types that an operating system can run or act on when opened, `.exe` and `.jar` among them. The extension decides. `.py` and `.sh` scripts aren't in that set.

**2. Is it a `.js`, `.ps1`, or `.bat` script?** Scripts such as these need both the value `all` and Claude Desktop 19.28495.1 or later.

**3. Is the key unset or empty on a device that looks administered?** Claude Desktop then applies `limited`, and does the same when it can't run the check. Look for configuration from the Enterprise Admin Console or a bootstrap server. Look for a Claude Desktop profile or policy in a managed location, whatever keys it holds and even if it is per-user, and for a file, profile, or policy in Claude Code's policy locations on the device. Empty leftovers count: the directory for Claude Code's `managed-settings.json`, or a `SOFTWARE\Policies\Claude` or `SOFTWARE\Policies\ClaudeCode` key under `HKLM` or `HKCU`. You can rule out server-managed settings, managed settings on the SSH host or in the WSL distribution, and MDM enrollment on its own, because none of them is a sign.

**4. Did it work earlier in the same app session?** With the key unset, a running app drops from `all` to `limited` at the first download after a profile, a policy, or Claude Code's managed settings appear.

**5. Was the policy just removed?** Loosening isn't immediate. Once every sign of an administrator is gone, `limited` persists until Claude Desktop next launches.